Old session transcripts and other local session data in Claude Code can be removed once they pass an age you choose. For a limit of 20 days, write `"cleanupPeriodDays": 20` in `settings.json`, and anything of that kind older than the limit is deleted. A separate choice is where updates come from: to receive them from the stable channel, add `"autoUpdatesChannel": "stable"`. Both lines fit in a developer's personal `~/.claude/settings.json`.